Claude Code's Explanatory output style has been deprecated, but Anthropic has recreated it in plugin form. The recreation works through a SessionStart hook, which injects its instructions when each session begins. Its code is on GitHub in the repository `anthropics/claude-plugins-official`, which holds Anthropic's own plugins, under the path `plugins/explanatory-output-style`. Its README calls it the Explanatory Output Style plugin.